**We never changed any settings, yet Claude replies "Claude doesn't respond in channels that include guests." Why?**

This is the default behavior. Claude Tag posts that reply when two things are true: the Slack channel includes at least one guest account, and the **How should Claude work in channels with guests** setting is **Restrict** for the channel's scope, meaning the channel, workspace or **Slack** level that covers it. **Restrict** is the default value, so a single guest triggers the refusal with no configuration on your part.

Replies return if you remove the guests, move to a channel without guests, or change the setting to **Channel only** or **Full access**. Only an organization Owner can choose **Full access**.